**The route plan that had nowhere to go**

A bike-share operator's dispatch agent solves van routes for moving bikes between docks. The solver is slow, so Mei answers the call immediately with the sentence "Solver still running" and plans to attach the routes to the same call later.

The Claude API doesn't judge a call's state by that sentence. A first `tool_result` with no `status` is the final result, whatever its `content` says, and the call then accepts no late results. Async tools, available for custom tools on models that support them, depend on a field in that first result:

```json
{
  "type": "tool_result",
  "tool_use_id": "toolu_01",
  "content": "Solver still running.",
  "status": "running"
}
```

Mei keeps her sentence, since a running result's `content` should say that the work continues. She also declares the wait tool in `tools`, which any request containing a running result or a late result must have.